# Comparing ways in: Developer API key, Admin API key, no key, cloud platform

Four terms come up when developers ask how to authenticate with Claude. They answer different needs.

| Option | What it is for |
|---|---|
| Developer API key | Letting code call Claude through the Claude API |
| Admin API key | Managing an organization |
| A method with no key | Authenticating on Claude Platform without creating an API key |
| A cloud platform's authentication | Using Claude through that cloud platform |

**The two kinds of key.** A Developer API key is a secret created in the Claude Console. Once its value is in the `ANTHROPIC_API_KEY` environment variable, the SDK and the CLI find it on their own. An Admin API key has a different job: it manages an organization. A developer building a summarizer that sends text to Claude is looking for the Developer kind.

**Where the Admin API touches Developer keys.** The two areas meet in key management. Developer API keys can be managed with the Admin API.

**Skipping the key.** Creating a Developer API key is not the only route. Claude Platform has authentication methods that involve no key, so it is reasonable to look at those options before generating a secret that then has to be stored.

**Going through a cloud platform.** The Console's key creation steps are meant for the Claude API. A team that uses Claude by way of a cloud platform should set those steps aside and authenticate the way that platform instructs.